**Getting structured data with no function to run**

Mateo manages a community garden's sign-up inbox and wants each email reduced to a name and a plot size for his spreadsheet. His script asks Claude for JSON in the prompt, then trims the surrounding sentences. He skipped tools because he has nothing for Claude to call.

Tools in the Claude API serve two purposes. They support workflows that run client-side tools and functions, and, more generally, they fit whenever a developer wants the model to produce a particular JSON structure of output. Mateo defines a tool whose `input_schema`, a JSON schema, describes the structure he wants:

```json
[
  {
    "name": "record_signup",
    "description": "Record a garden plot sign-up from an email.",
    "input_schema": {
      "type": "object",
      "properties": {
        "name": {"type": "string"},
        "plot_size": {"type": "string"}
      },
      "required": ["name"]
    }
  }
]
```

When the model returns a `tool_use` block, its `input` holds the fields for his spreadsheet. Returning a `tool_result` is optional.